A developer at a manufacturing firm, setting up storage for a maintenance-manual chatbot, built a new Amazon S3 bucket with a role named `anthropic-efs-ingest`. Switching the bucket on fails, and the first `message` in `error.details.failed_checks` begins "Anthropic could not assume the verify role".

That message comes from the Claude Admin API activate request for External Storage, the registered bucket in customer-owned storage with Enterprise Frontier Safeguards (beta). It calls for three checks, in order:

1. Look at the IAM role names. A new bucket whose roles have fixed names fails this check.
2. Otherwise, confirm that the setup was created from Anthropic's setup file.
3. See whether an AWS organization policy is blocking Anthropic.

His case ends at the first step, since `anthropic-efs-ingest` is a fixed name. He deletes this External Storage, registers a new bucket name, and uses the setup file.